How should the expression half of a paired single-cell dataset be trimmed before joint modeling? A graduate student studying tumor samples asks this while staring at a raw count matrix.

The MultiVI reference in the scvi-tools skill of Anthropic's bio-research plugin prepares RNA for the MultiVI model with the standard scvi-tools pipeline. It filters cells with `min_genes=200` and genes with `min_cells=3`, stores the counts in a layer, and keeps 4,000 highly variable genes (HVGs).

```python
sc.pp.filter_cells(adata_rna, min_genes=200)
sc.pp.filter_genes(adata_rna, min_cells=3)
adata_rna.layers["counts"] = adata_rna.X.copy()

sc.pp.highly_variable_genes(
    adata_rna,
    n_top_genes=4000,
    flavor="seurat_v3",
    layer="counts",
    batch_key="batch"  # If multiple batches
)
adata_rna = adata_rna[:, adata_rna.var['highly_variable']].copy()
```

In this code `sc` is `scanpy` and `adata_rna` is the RNA AnnData. The `batch_key="batch"` argument belongs there if the student's data has multiple batches. The last line subsets the object to the selected genes.